**Python has `identity_token_provider`. What's it called in Go and TypeScript, and is it invoked only once?**

*Porting an AKS service that federates to the Claude API through Microsoft Entra.*

Each Anthropic SDK names the option differently:

| SDK | Option |
|---|---|
| Python | `identity_token_provider` |
| TypeScript | `identityTokenProvider` |
| PHP | `identityProvider` |
| C# | `IdentityTokenProvider` |
| Go | `option.WithFederationTokenProvider()` |
| Java | `IdentityTokenConfig` |
| Rust | `.identity_token()` |

Once you supply it, the SDK performs the exchange of the Entra token at `POST /v1/oauth/token` and runs the refresh loop. Where the option takes a token provider, the SDK calls the provider again for every refresh, so expect repeated calls. Your code covers only the earlier step of getting the Entra token.